**New to this. I used the API key I already had and the Claude Tag API said "this API takes a scoped API key that is bound at the organization level". What key does it want?**

That message comes with status `403` and the code `organization_level_scoped_api_key_required`. The Claude Tag API, a beta for Claude Enterprise organizations only, needs an Enterprise Admin API key that belongs to your organization as a whole, and what you sent isn't one. Ask your organization's primary owner to provide such a key, then send it in the `x-api-key` header.